A hobbyist runs an MCP server over HTTP on her laptop to manage a recipe collection. She has begun writing middleware that inspects which hostname and origin each request claims.

The MCP TypeScript SDK handles that check for her. `createMcpExpressApp`, from `@modelcontextprotocol/express`, creates the Express app and validates the `Host` and `Origin` headers of a server bound to localhost. The authorization example for protocol version 2026-07-28 creates the app with it and listens on port 3000 at the loopback address:

```typescript
import { createMcpExpressApp } from "@modelcontextprotocol/express";

const app = createMcpExpressApp();

app.listen(3000, "127.0.0.1", (error) => {
  if (error) throw error;
  console.log(`MCP server listening on ${MCP_SERVER_URL}`);
});
```

`MCP_SERVER_URL` is `new URL("http://localhost:3000/mcp")`. Header validation is separate from token checking, which the example adds with `requireBearerAuth` from the same package.